Status, type, and creation time each applied to a particular resource as of May 6, 2026. A developer picking out sessions used status, while one picking out events used type or the time of creation. These three filters belonged to the additional filtering and sorting options released that day for Claude Managed Agents, Anthropic's managed agent harness in beta.